**Q: How does Claude Code kill something running in the background? What if the ID is wrong?**

The built-in `TaskStop` tool does this. Given the ID of a running background task, it stops that task. It handles agents as well: `TaskStop` accepts a teammate from an agent team, or a named background agent, identified by either agent ID or name.

A wrong ID produces an error with useful content. When no task matches the ID, the error message lists the background agents that are currently running, each with its ID and description. That listing includes agents that were spawned by another agent, so the right target can be picked out from the error itself.